House hunters upload dozens of photos to a property-search assistant on Claude Fable 5.1, and its developer has a size cap that silently removes the oldest images. He suspects that the cap costs Claude its earlier reasoning and wants to know what else to look for.

The suspicion is right. Claude Fable 5.1 has preserved thinking: the Claude API requires each replayed `thinking` block to match the messages that came before it. These edits to message history break the match:

- truncation of earlier turns
- client-side compaction
- a per-turn reminder that is injected and then stripped
- old tool results trimmed later
- media dropped by a size cap
- a lossy round trip through the app's own message types

Each one loses the reasoning after the edit point (`drop_block`) or fails the request (`error`). He should search the code for all six and make the history append-only.